On Sunday mornings a high school chemistry teacher reviews his finances, and his questions are mostly about his own Public account: what he holds, what has happened lately and which orders he has. He wants to know whether Claude can be connected to that kind of information. The Public Holdings connector, which brings a Public investment portfolio into Claude, includes five tools whose names point to accounts, portfolio and orders:

```
get_accounts
get_portfolio
get_history
get_order
get_orders
```

A tool is a named operation that the connector offers Claude. Orders have two separate entries, the singular `get_order` and the plural `get_orders`. These five are part of the connector's 24 tools, and they fit its stated purpose of letting users check their holdings from inside Claude.